**I've spent the afternoon fighting with the Claude GitHub App. Our org is on zero data retention for Claude Code, and the link to our Claude organization just won't go through. My plan is to raise my GitHub role, widen the app's permissions, then disconnect GitHub and connect it again. Which should I try first?**

You can skip all three, as none of them will make the link work. With zero data retention (ZDR) enabled for Claude Code, adjusting roles on GitHub, editing app permissions there, and disconnecting then reconnecting GitHub all leave the outcome the same. The link depends on Anthropic storing your organization's GitHub connection, which ZDR rules out. Bring the need to your Anthropic account team and discuss your ZDR configuration with them.